Reviewing a draft deck the night before a client meeting, a managing director wanted a short list to check it against: had the content been dropped into the firm's template faithfully, or had headings, fonts and slide order drifted?

Four rules for adapting to a specific template appear in the Content Mapping Reference of the pitch-deck skill, part of the Pitch Agent plugin in Anthropic's financial-services repository. Follow the template: if it uses different section names, use those. Match its style by using its existing fonts, colors and bullet styles. Preserve its structure, and don't rearrange sections unless necessary. Respect its spacing, so that content fits the designated areas without overflow. The reason given is that the job is to populate the template as designed. The director can check each slide for renamed sections, foreign fonts or bullets, moved sections and text spilling out of its box.